`"ttl": "1h"` still has a role on Claude Fable 5.2, Claude Fable 5.1 and their Mythos counterparts, where `max_tokens: 0` keep-alive requests are usually the cheaper way to hold a prompt cache entry through 5-60 minute gaps. Use the 1-hour TTL (time-to-live) when the request cannot be reshaped into a keep-alive: when it relies on structured outputs (`output_config.format`), or when it sits inside a Message Batches request.

```json
"cache_control": {"type": "ephemeral", "ttl": "1h"}
```